To find out which granular OAuth scope a given Zoom API endpoint takes, a developer needs an endpoint-to-scope mapping. Zoom documents granular scopes at developers.zoom.us/docs/integrations/oauth-scopes-granular/, and that page is the one cited by a mapping kept in the anthropics/knowledge-work-plugins repository on GitHub. Each table row there pairs an API endpoint with its granular scopes. The mapping belongs to the OAuth skill of the Zoom plugin for Claude, and it lives at `partner-built/zoom-plugin/skills/oauth/references/granular-scopes.md`.